**BYOP mode in the Zoom Cobrowse SDK skill**

BYOP stands for Bring Your Own PIN. It is a mode described on the "BYOP Custom PIN" example page of the `cobrowse-sdk` skill, which belongs to the partner-built Zoom plugin for Claude in Anthropic's `knowledge-work-plugins` GitHub repository. According to that page, BYOP mode lets a developer control how the PIN is generated and what format it takes, with both handled inside the developer's own application flow. The file is `partner-built/zoom-plugin/skills/cobrowse-sdk/examples/byop-custom-pin.md`.